Placeholder `idx` values in PowerPoint are specific to each template, so a skill built around one company's template has to record its own numbers. During template analysis they are read from each layout's placeholders with python-pptx:

```python
ph_idx = ph.placeholder_format.idx
```

Recording those values in the generated SKILL.md is the fifth rule, "Document placeholders by idx", that Anthropic's ppt-template-creator skill sets in the financial-analysis plugin of the anthropics/financial-services repository.